The Keyword Research for Etsy plugin in the Claude marketplace includes one connector and five skills. Its connector is named Makebox and connects to mcp.makebox.ai. The skills are compare-keywords, find-keywords, keep-keyword-list, learn-from-top-listings and niche-report. Between them, according to the listing, they cover comparing keywords, finding new ones, maintaining a saved list, studying top listings and reporting on a product niche.